**Why an MCP link request can only be declined**

About 8,000 characters is the point where a link with nothing to escape becomes too long for Claude Code to open on behalf of an MCP server. For a link built largely of percent-escapes, with `%` as every third character, the limit arrives near 4,000. The gap exists because the link goes to the system's URL handler as a command-line argument, where characters like `&` and `%` gain three escape characters each and so count fourfold. Beyond the limit, declining is the only choice. This cap applies to URL-mode elicitation requests.